`system_rerendered`, `tool_set_changed` and `tool_schema_changed` are preserved-thinking patterns on the Claude API that mark an edit to the system prompt or tools ahead of a replayed thinking block. A mid-conversation model switch can set them off indirectly. Changing the `model` field alone never fails the prefix check, which verifies that the conversation before a block is unchanged. The edit comes from a re-rendered prompt or tool list that persists past the switch, such as a fallback banner or a prompt keyed to whichever model responded last.